**Approving one email change without granting standing permission**

When Claude, working through the Gmail connector, asks before sending an email or marking one as spam, you can say yes to that request alone. The next change brings a fresh request, unlike the **Always allow** tool permission, which lets Claude use a tool without asking. After reading what Claude proposes, the option to select is **Allow once**.